# Help desk card: "Claude Code was working and now it isn't" (Claude for Government)

This card covers users who have already signed in to the Claude Code command-line tool through the Claude for Government gateway, where Claude Code is in early access. Ask the caller to read out the error text.

**Caller reads: `Claude Code is not turned on for your organization`**

Each request in a previously working session returns this 403 error. The likely explanation is that an administrator turned off the **Claude Code** switch, found under Product availability on the **Config** page, while Claude Code was running. Escalate to whoever manages the level where it was turned off. As soon as the switch is on again at that level, the caller's next request goes through.

**Caller reads: `TLS certificate changed since you connected`**

Claude Code also asks for `/login`. Either the gateway certificate was renewed, or the agency's TLS inspection now presents another certificate. Handle it in this order:

1. Confirm the new fingerprint with your Anthropic representative, or with the team running the inspection.
2. Send the fingerprint to users.
3. Have them run `/login` at the Claude Code prompt, accept the fingerprint, and complete sign-in.

**Verifying the connection**

Once the caller is signed in, have them run `/status` inside Claude Code. A device connected through the gateway lists **Enterprise managed settings (remote)** among its **Setting sources**, displays the agency's gateway address beside **Gateway URL**, and names **Cloud gateway** as the **API provider**.